**Q: Primary Owner here, never done this. Do I need the developer Console to give Claude Enterprise our AWS key?**

No, Claude Enterprise setup for customer-managed encryption keys (CMEK) happens in claude.ai. Open **Organization settings**, go to **Data and privacy** (https://claude.ai/admin-settings/data-privacy-controls), and find **Encryption keys**.

Click **Add key**, enter a **Display name**, and select **AWS KMS**. Tick the checkbox confirming that you have read the CMEK documentation, then click **Continue**. Check that your key policy contains the **Organization ID for the key policy** shown in the dialog, paste the ARN into **KMS key ARN**, and click **Add**.

That final click can't be undone. The organization gets only one key, it can't be removed or replaced, and some features turn off or change for every user.